# Worked example: a token report in the TypeScript Claude Agent SDK

This single-shot script takes each number from the message type that reports it correctly.

```typescript
import { query } from "@anthropic-ai/claude-agent-sdk";

const seenIds = new Set<string>();
let input = 0, cacheWrite = 0, cacheRead = 0, output = 0;

try {
  for await (const message of query({ prompt: "Summarize this project" })) {
    if (message.type === "assistant" && !message.parent_tool_use_id) {
      const { id, usage } = message.message;
      if (!seenIds.has(id)) {
        seenIds.add(id);
        input += usage.input_tokens;
        cacheWrite += usage.cache_creation_input_tokens ?? 0;
        cacheRead += usage.cache_read_input_tokens ?? 0;
      }
    }
    if (message.type === "result") {
      output += message.usage.output_tokens;
      console.log(message.modelUsage);
    }
  }
} catch (error) {
  console.error(`Session ended with an error: ${error}`);
}
console.log({ input, cacheWrite, cacheRead, output });
```

**Output tokens** are summed over result messages. Claude Code places the real count there once the API reports it at the end of a response, and each result's `usage` covers the main loop for one turn.

**`modelUsage`** is printed and not summed, because it is a running total like `total_cost_usd`. It breaks usage down by model and includes subagents. Python names it `model_usage`.

**Cache tokens** have their own counters, apart from `input_tokens`. Creation tokens build new cache entries at a higher rate than standard input, while read tokens come from existing entries at a lower rate. TypeScript types both on `Usage`. The Python equivalent on a `ResultMessage` is a dict lookup such as `message.usage.get("cache_read_input_tokens", 0)`.

**After a crash** with no usable earlier result, the deduplicated `input`, `cacheWrite` and `cacheRead` counters are what survives. Output tokens, USD cost and subagent usage can't be rebuilt from assistant messages, since per-step `output_tokens` is a placeholder. In streaming input mode, only assistant messages after the last result would be summed.